**Q: How do I pass credentials to an HTTP MCP server from my Claude Code plugin?**

Put them in a `headers` object. The MCP (Model Context Protocol) server types reference in the plugin-dev toolkit's mcp-integration skill, in the anthropics/claude-plugins-official repository, shows three header patterns for HTTP servers. The token-based pattern sends a bearer token:

```json
{
  "headers": {
    "Authorization": "Bearer ${API_TOKEN}"
  }
}
```

The API key pattern uses a dedicated header:

```json
{
  "headers": {
    "X-API-Key": "${API_KEY}"
  }
}
```

The custom auth pattern pairs an auth token with a user ID:

```json
{
  "headers": {
    "X-Auth-Token": "${AUTH_TOKEN}",
    "X-User-ID": "${USER_ID}"
  }
}
```

In all three, the credential is a `${...}` environment variable reference rather than a literal value written into the configuration.